**Q: Does the Claude Compliance API log changes to the Claude Code quick web setup setting?**

Yes. When the Claude Code quick web setup setting is changed for your organization, the activity feed (`GET /v1/compliance/activities`) records it inside a `ClaudeOrganizationSettingsUpdated` activity. Look through that activity's `updates` array, which lists the changed settings, for the entry whose `type` is `claude_code_quick_web_setup_enabled`. The entry gives the value after the change in `current_value` and the value before it in `previous_value`. Each field is optional and holds a boolean or null. For example, this entry shows the setting being turned off:

```json
{
  "type": "claude_code_quick_web_setup_enabled",
  "current_value": false,
  "previous_value": true
}
```